Sales slides for a call-center analytics product are due Friday, and one draft bullet promises customers zero data retention (ZDR). The product doesn't call Anthropic directly. It uses Claude through a cloud platform, and the developer reviewing the slide isn't sure the promise can be made.

For an organization that uses Claude through a cloud platform and plans to offer ZDR to its end customers, the first move is to ask the account team whether it can. End customers are the customers who use Claude through the product, here the call centers. The bullet should wait for that answer. The related feature is user profiles, which let Anthropic tell each end customer's traffic apart, and cloud platform users start with the guidance titled "Use user profiles on a cloud platform."